Forty words that make the point do better than 118 words that circle around it, so a word limit on an outreach message marks the most it may contain and not a length to aim for. Repetition in the subject line is a separate hazard: reuse one subject four times and the messages pile into a single thread that feels like nagging. Giving each message a subject that matches its angle avoids this. Both claims are made by outreach-composer, a skill in Anthropic's Small Business plugin, as rules for all of its sequences.